**Where to run `docker compose up --build -d`**

`docker compose up --build -d` both builds and starts the development stack of self-hosted Claude Managed Agents. Run it from the `compose` directory of the extracted release archive, after the `.env` file is in place there:

```bash
docker compose up --build -d
```

The first time, the build pulls from three places: Docker Hub, the Alpine package repositories and GitHub releases. The host needs network access to all of them for that first start.